**Worked example: onboarding Example Co to Enterprise Frontier Safeguards on Google Cloud (Python SDK)**

A platform serves Claude to end customers through Claude Models on Google Cloud (Google managed), and its project is enrolled in Enterprise Frontier Safeguards (EFS), a beta feature that stores retained prompts and responses in the platform's own bucket. Example Co is its first end customer. It is new, and it uses the platform's product and bucket.

Because this is the first onboarding, the engineer changes credentials. She unsets `ANTHROPIC_AUTH_TOKEN`, leaves the `ant` CLI's admin profile, and signs in with the CLI to the default workspace. Another credential for onboarding calls would also have been allowed.

Next comes eligibility. She downloads Anthropic's eligibility list, finds a match for Example Co, and notes the list's ID, `elst_011CZkZEw1jJdr7oATSiWoB2`. Had there been no match, she would have asked the Anthropic account team.

A single call then creates Example Co's user profile, the per-customer record whose ID goes on every request, and marks it eligible. It needs the list ID and the default workspace's ID:

```python
import anthropic

client = anthropic.Anthropic()

profile = client.beta.user_profiles.create(
    name="Example Co",
    policy_attestations={
        "efs_edc_20261119": {
            "type": "list",
            "eligibility_list_id": "elst_011CZkZEw1jJdr7oATSiWoB2",
        },
    },
    workspace_id="wrkspc_01JwQvzr7rXLA5AGx3HKfFUJ",
    betas=["platform-efs-attestation-2026-11-05"],
)
profile_id = profile.id

profile = client.user_profiles.retrieve(profile_id)
print(profile.programs)
```

She stores the returned ID, which begins with `uprof_`, and reads `programs.efs.status` from the retrieved profile. The first check shows `pending`, so she looks again later. Once it reads `active`, she can send Example Co's requests. A status of `rejected` would have meant that Example Co can't use EFS.